Yuki builds a language-practice app on Zoom's Video SDK. Her control connection opens, and she now has to introduce her app with a first message, but she sees no field for a session ID. The low-level RTMS connection example in the Zoom plugin, within Anthropic's knowledge-work-plugins repository, shows the handshake sent when the signaling socket opens:

```javascript
signalingWs.send(JSON.stringify({
  msg_type: 1,
  protocol_version: 1,
  client_id: process.env.ZOOM_CLIENT_ID,
  meeting_uuid: idValue,
  stream_id: rtms_stream_id,
  signature: signature,
  media_type: 9  // AUDIO(1) | TRANSCRIPT(8)
}));
```

Type 1 is the handshake request. The seven fields are `msg_type`, `protocol_version`, `client_id`, `meeting_uuid`, `stream_id`, `signature` and `media_type`. Despite its name, `meeting_uuid` carries either a meeting UUID or a Video SDK session ID, so Yuki puts her `session_id` there.